Set Workspace Rate Limits is an operation among the Claude API's beta organization endpoints. It sets or clears rate-limit overrides for one rate-limit group in a workspace, and it uses the `POST` method:

```
POST /v1/organizations/workspaces/{workspace_id}/rate_limits/{rate_limit_id}
```

Two placeholders appear in the path, `{workspace_id}` and `{rate_limit_id}`. Setting an override and clearing one both go through this same endpoint.